**A conversation at the whiteboard**

Priya and Tomás were tuning a coding agent on the Claude Messages API. Claude Haiku 4.5 was the executor, and it consulted a stronger advisor model through the beta advisor tool (`advisor_20260301`).

**Tomás:** My system prompt says "the advisor should be brief," and the advice is still long.

**Priya:** That sentence describes the advisor in the third person. The advisor gets your system prompt and user messages as quoted context about the executor's task, and it follows instructions addressed to it much more reliably. Try this in the user message: `(Advisor: please keep your guidance under 80 words. I need a focused starting point, not a comprehensive plan.)`

**Tomás:** Any side effects?

**Priya:** In Anthropic's testing that line made the executor consult more often, yet total cost ended lower, since each consult was shorter. The strongest cost-versus-quality tradeoff comes from pairing it with the timing guidance in the suggested coding-task system prompt, or with the alternative Haiku block. That block suits mostly-coding workloads. A close variant cost about 4 percentage points of accuracy on an internal browse-comprehension benchmark.

**Tomás:** More consults worries me. I want at most five per conversation.

**Priya:** Count them client-side, and after the fifth, send requests without the advisor tool in `tools`.

**Tomás:** Then I have to delete the old `advisor_tool_result` blocks?

**Priya:** No, they can remain in the message history. Watch the thinking blocks instead. If you send earlier ones back, removing the tool can trigger a 400 error. Set `prefix_mismatch_behavior` to `"drop_block"` to prevent that.